"We can drop the second tracking project," writes a developer at a climbing gym membership platform. She found rows marked `"customer_type": "subscription"` in the daily Claude Code export and concluded that colleagues on personal Pro and Max plans are already counted.

That conclusion is wrong. The export comes from the Claude Code Analytics API, where `customer_type` is the type of customer account and holds either `api` or `subscription`. Whichever value appears, the record describes usage authenticated against your Claude Console organization. Usage from someone signed in with a Claude subscription plan (such as Pro, Max, Team, or Enterprise) is attributed to their claude.ai organization and is not returned.

The second project should stay. For the Pro and Max users, OpenTelemetry export is the option that works, since the claude.ai Analytics dashboard requires a Team or Enterprise plan.